The agent created in the self-hosted Claude Managed Agents quickstart has the built-in tools and does not stop to request your permission before running them. Both properties come from its Markdown definition, `quickstart-agent.md`, which the `ant` CLI applies with `ant apply --yes quickstart-agent.md`. In that file's front matter, the tool list contains one entry, of type `agent_toolset_20260401`:

```yaml
tools:
  - type: agent_toolset_20260401
```